**Decision guide: will an MCP problem stop the session from being created, or appear later?**

Failures involving Model Context Protocol (MCP) servers reach a Claude Managed Agents application (beta, header `managed-agents-2026-04-01`) at two different moments, and each moment needs its own handling code. A session is a running instance of an agent, and the agent lists its MCP servers in `mcp_servers`.

*Handle these around the session creation call:*

- **The host is not allowed.** Creation compares each declared server's host with the environment's networking. Under `limited` networking, a host missing from `allowed_hosts` produces a 400 error. Add the host to the list, or set `allow_mcp_servers` to `true` in the environment's networking, which turns the check off.
- **The organization has turned off the MCP connector.** An organization admin can do this in the Claude Console, although the setting is not available on Amazon Bedrock. Creating a session whose agent has MCP servers then fails. Updating a session to add an MCP server fails too, and so does validating an MCP OAuth credential in a vault, the registered collection of credentials that sessions reference by ID.

*Handle these in the session event stream:*

- **The server is unreachable.**
- **The server rejects the supplied credential.**

Neither of these two blocks creation, because creation tests neither MCP connectivity nor credentials. The session starts, and you can still interact with it. It reports the problem through a `session.error` event, which names the affected server in `mcp_server_name` and includes a `retry_status`.

A successful creation call therefore tells you that the networking check passed and that the connector was not blocking the request. It tells you nothing about whether the server is up or the token is valid, so an application that depends on MCP tools needs to watch for `session.error` as well.